**Can I still leave the base URL off a dummy `HttpRequest`?**

*I've always built throwaway `HttpRequest` objects with just a method, since the interceptor I'm testing only touches headers. The base URL is optional on that builder, isn't it?*

It was optional in v2 of the Claude API Java SDK, where `build()` handed back a request whose `baseUrl()` was `null`. That stops working in the next major version, the one that uses API version `2026-10-21`. An `HttpRequest` that you construct yourself must have a base URL, and `build()` throws an `IllegalStateException` when it is missing. Add `.baseUrl("https://api.anthropic.com")` to the builder chain in your test fixtures. Only hand-built requests need the edit, because the requests that the SDK creates already carried a base URL.